**Who gets the update prompt on a multi-user Mac**

Which standard users macOS asks for administrator credentials on a multi-user Mac depends on how an earlier Claude Desktop update went in. If it installed for one standard user, the other standard users are asked before the following update. If it installed for an administrator, or an administrator typed a name and password at the prompt, all standard users are asked. A third-party (3P) deployment avoids this on such Macs by having IT deploy each version and stopping automatic updates, which is done by setting `disableAutoUpdates` to `true`.